A tutoring startup is improving its Claude-based chemistry helper against a fixed set of graded cases. One group of failures, questions on balancing equations, has survived three rounds of new prompt material. The author reads her additions again, finds them accurate, and opens the editor to write a fourth version.

The `/claude-api hillclimb` workflow sets a stopping point here. When one failure bucket resists three rounds of content that looks correct, re-read its rubric, the criteria the grader scores against, before writing round four.

The reason is grader drift: a rubric that is subtly wrong for one feature, or a stale canonical answer, produces a bucket that no added content can move. She therefore opens the equation rubric first. If she changes it, she re-grades everything, quantifies the shift, and decides whether the existing rounds still stand.